**Changing how often Claude Code asks for approval**

If Claude Code is stopping for approval more often than you like, or less often, press Shift + Tab. That key combination moves you through the available levels of oversight, from being asked about every edit and command to working without routine prompts. These levels are called permission modes, and Manual, Auto-accept and Auto are among the ones the shortcut cycles through.